Imagine a colleague with permission to read Secrets in the Kubernetes namespace of your Claude Enterprise MCP tunnel. If you deploy a certificate authority (CA) together with its key, that colleague can read the key, as can anyone able to read `data/` on Docker Compose. A company CA therefore never belongs there; a CA dedicated to the single tunnel does. The procedure that places the key this way is **Replace your own CA**, meant solely for people who supplied both a CA and its key when they deployed.